Porting an application that appends system instructions mid-conversation from Microsoft Foundry (hosted on Anthropic) or Claude Models on Google Cloud (Google managed) to Amazon Bedrock (bedrock-runtime) raises two checks. First, the Messages API calls must go through InvokeModel, because mid-conversation system messages are not available through Converse. Second, the model must be on the bedrock-runtime list. Twelve of the thirteen models carry over, including Claude Mythos 5.2 and Claude Mythos 5.1. The one that does not is Claude Mythos 5.